A friendly preamble ahead of the content gets in the way when a response should open directly with a fixed structure. One way to skip it is to supply the first part of the `Assistant` turn yourself, already in the target format, such as the opening `<report>` tag of an XML report. Doing so also enforces that structure on the response. The technique is called prefilling Claude's response, and it is unavailable on Claude Mythos Preview and on Claude 4.6 and later models.